**Iterating on MCP server code in isolation**

A developer working on a Python Model Context Protocol (MCP) server can edit the code, try the tools one at a time, check what they return and track down problems in isolation, all with no complete application set up around the server. This cycle of changing, testing, verifying and debugging is the workflow supported by the MCP Inspector, which is built into the Python MCP SDK and runs in a browser.